A teacher who codes her own web classroom wants to message pupils, hand out a worksheet file, pass text commands between participants and record the lesson with a pause for the break. She looked for these calls on the media stream and did not find them.

The Zoom Video SDK for Web puts them on feature clients, obtained from the `VideoClient`. The Zoom plugin's navigation guide gives the paths:

- `client.getChatClient()` returns a `ChatClient` with `send(message)`, `sendToUser(userId, message)`, `sendFile(file, receiverId)` and `downloadFile(fileUrl, ...)`.
- `client.getCommandClient()` returns a `CommandChannel` with `send(text)` and `sendToUser(userId, text)`.
- `client.getRecordingClient()` returns a `RecordingClient` with `startCloudRecording()`, `stopCloudRecording()`, `pauseCloudRecording()` and `resumeCloudRecording()`.

```js
client.getChatClient().sendFile(file, receiverId);
client.getCommandClient().send(text);
client.getRecordingClient().pauseCloudRecording();
```